Chloe has inherited Claude Code administration at a fintech startup. She finds policy in the web admin console, in a Mac profile, in JSON files and in a Windows user's registry, and wants to know which outranks which.

Claude Code ranks its managed settings sources, the channels that carry organization policy, in this order, highest priority first:

1. Remote settings, delivered from claude.ai as server-managed settings or by a Claude apps gateway.
2. MDM or OS-level policies: the macOS plist or the HKLM registry key.
3. Managed settings files: `managed-settings.d/*.json` and `managed-settings.json`, merged together as one source.
4. The HKCU registry, available on Windows and under extra conditions on WSL.

This order holds whether `managedSourcesBehavior` is `"first-wins"` or `"merge"`. If Chloe sets a provider or `ANTHROPIC_BASE_URL`, she should check on a machine whether remote settings are skipped.